Several items can be written up in identical form without a separate sample for each. Anthropic demonstrates this with a prompt to Claude that ends:

```text
Now, analyze AcmeGiant and AcmeDataCo using this format.
```

In the sample reply, the AcmeGiant write-up and the AcmeDataCo write-up repeat the same elements: `<name>`, `<overview>`, a `<swot>` element nesting `<strengths>`, `<weaknesses>`, `<opportunities>` and `<threats>`, and finally `<strategy>`. Both took their structure from one example format, a `<competitor>` template filled with placeholder text for a stand-in company called Rival Inc.